**Four terminal windows and colliding edits**

Freelancer Jun juggles a bug fix, a refactor, and two experiments in one repository. He keeps four terminal windows open with the Claude Code CLI, loses track of which is which, and sees the sessions change the same files.

Separate terminals are how the CLI runs multiple sessions. To isolate a CLI session, Jun starts it with the `--worktree` flag, which gives it its own worktree, a separate working copy of the repository:

```bash
claude --worktree
```

The Code tab in Claude Desktop covers both needs in one window. Each conversation is a session with its own chat history, multiple sessions appear as sidebar tabs and run in parallel, and a session can run in its own worktree. Desktop suits Jun when he wants to manage parallel sessions in one place.